**Covering the full log history under a new key**

Two checks cover all earlier entries once Anthropic rotates the signing key of the Access Transparency transparency log (beta). Verify a single checkpoint carrying the new key's signature, then verify a consistency proof that reaches it from the checkpoint you stored before. This works because each checkpoint commits to everything logged so far, and proving append-only growth is independent of the older signature's key. Your saved checkpoint therefore remains usable as the place to start.